**Briefing: the Image Generator plugin by MegaScenes**

Image Generator is a plugin for Claude, made by MegaScenes and listed in the Claude plugin marketplace at claude.com/marketplace/plugins/image-generator. The listing describes its purpose as shape illustration. In practice this means one kind of output: a modular pattern tile, assembled from explicit shapes, repetitions, layout and palette. The finished tile is saved in the user's MegaScenes library.

*How the tiles are made.* The name might suggest a tool that turns a prompt into a picture with a generative model, but the listing states otherwise: "Pattern tiles composed without a generative media model." A tile is put together from its stated parts, namely the shapes, their repetitions, the layout and the palette.

*Who stands behind it.* Marketplace listings show a developer tier, and Image Generator's tier is Verified. Verified plugins come from developers whose identity Anthropic has verified. The label is a statement about the identity of the developer, and the maker named on this listing is MegaScenes.

*What it connects to.* Among the items included with the plugin is a connector named Image Generator Megascenes. That connector connects to megascenes.com.

**At a glance**

| Item | Detail |
|---|---|
| Plugin | Image Generator |
| Maker | MegaScenes |
| Developer tier | Verified |
| Output | Modular pattern tile |
| Saved in | The user's MegaScenes library |
| Connector | Image Generator Megascenes, connecting to megascenes.com |